**Get Chat Project Usage and Get Project Usage**

Get Chat Project Usage and Get Project Usage are two separate project endpoints in the Claude platform's beta organization Analytics API. Both return per-project activity for a given day, and both use cursor-based pagination. The first has `apps/chat` in its path, while the second sits directly under `analytics`.

```
GET /v1/organizations/analytics/apps/chat/projects   # Get Chat Project Usage
GET /v1/organizations/analytics/projects             # Get Project Usage
```